**Telling MCP clients when a resource last changed**

A client that sorts resources by recency, or shows their modification times, needs a timestamp from the Model Context Protocol (MCP) server. The server can supply one in ISO 8601 format, such as `"2025-01-12T15:00:58Z"`, among the optional hints attached to the resource:

```json
{
  "uri": "file:///project/README.md",
  "name": "README.md",
  "annotations": { "lastModified": "2025-01-12T15:00:58Z" }
}
```

Under specification version 2026-07-28, the annotation that records the time of the latest modification is `lastModified`.